A department head wants his project coordinators trained to hand multi-step work to Claude, and he must block calendar time and tell them what the training covers.

The Claude Academy course "Introduction to Claude Cowork" takes 2.5 hours and includes 1 quiz. It has four parts:

- **Meet Claude Cowork** (4 lessons): what Cowork is, setup, and a first end-to-end task.
- **Make Claude Cowork yours** (4 lessons): global instructions, projects, skills, and plugins.
- **Use Claude wherever you work** (2 lessons): Claude in Chrome and the Claude add-ins for Word, Excel, PowerPoint, and Outlook.
- **Sharing and safety in Claude Cowork** (4 lessons): reviewing plans and outputs, validating skills, and sharing plugins and workflows.

Each coordinator needs a paid Claude plan (Pro, Max, Team, or Enterprise), plus the Claude desktop app for lessons on folders on their computer.